Computer use lets Claude operate a desktop app through the developer's program. It is one of the topics in the Claude Academy course "Tool use with the Messages API". Trying it takes more setup than the other techniques in the course: besides an API key from a Claude Console account, the developer needs a desktop running in a container and their own code to drive that desktop.